**`--strict-mcp-config` with `claude agents`**

`--strict-mcp-config` is a configuration flag accepted by `claude agents`, the Claude Code command that opens agent view (research preview). It skips the MCP servers configured in places such as `.mcp.json` and loads the ones you pass with `--mcp-config`. Like other configuration flags, it is passed through to the sessions you dispatch from the view.

```bash
claude agents --strict-mcp-config --mcp-config <file-or-json>
```

A managed MCP file, `managed-mcp.json`, is a separate case that this description doesn't cover.